**Timeline: what appears, and when, after you save EFS settings**

Saving Enterprise Frontier Safeguards (EFS, beta) settings for a Claude Platform workspace doesn't make them effective at once. This timeline follows a workspace with its own bucket and a customer-managed key.

**At save.** The bucket selected under **Sealed Safety Data storage** may not be in use yet. Until it is, Sealed Safety Data (encrypted prompts, responses and model reasoning) might go to Anthropic-managed storage. One exception is an existing workspace on Legacy Zero Data Retention that gets its first bucket, for which Anthropic retains no more than before. Send only test requests with no sensitive data.

**When the bucket selection takes effect.** New objects begin to land under `slab/` or `safeguards-data/slab/`. Note the time of the first one.

**Ten minutes after the first new object.** Real traffic can begin.

**When the key takes effect.** On a workspace that already serves traffic, this can be up to a day after saving. From then on, the key's audit log records calls from Anthropic. The log doesn't hold one entry for each request, so its count can't be matched against your API traffic.

**Where the timeline doesn't apply.** Suppose a second workspace was already writing to the same bucket. Objects arrive under those prefixes regardless of your change, so there is no first object to start the 10 minutes from. In that case the next step is a question to your Anthropic account team, asked before any real traffic is sent.